In a Claude Desktop SSH remote session, Claude Code on the host depends on an inference credential that is usable on that host. An inference endpoint located on the user's own device must be replaced with one reachable from the host. A refused credential kind must be swapped for a kind that works remotely, and an Amazon Bedrock named profile has its own requirements to verify. Either problem is named in the details of the card "SSH sessions can't use your model provider settings".